**Inviting many colleagues to a Claude project at once**

A pasted list of email addresses shares a Claude project with a group in bulk, while a name or single email address adds one person. Either way, each member gets a permission level, and clicking "Share" sends the invitations. All of this begins by opening the project and clicking "Share project" beside its name, on the right. It requires a Team or Enterprise plan where the admin hasn't turned off project sharing.